A field-service app for iOS 27 lets technicians ask Claude about equipment manuals. The developer hopes to upload each manual to Anthropic once and then point to it from later conversations in Swift.

The Claude Platform feature behind that idea is the Files API, and the app cannot reach it through Claude for Foundation Models. That beta Swift package conforms Claude to the `LanguageModel` protocol of Apple's Foundation Models framework and surfaces only what Apple's provider protocol can express. The Files API has no representation there.

Some content still travels through the session itself. With a model whose capabilities include image input, a technician's photo can be passed through the framework's standard session API, and the package converts it to the Claude API's image format. A design that depends on the Files API needs a path outside this package.